**Q: Work ID, session ID, work secret: I keep mixing these up. What's each one, and do I have to set any of them?**

These three variables describe one claimed job in self-hosted Claude Managed Agents (beta), when `ant beta:worker poll` hands it to an `--on-work` script.

| Variable | Meaning | Who sets it |
| --- | --- | --- |
| `ANTHROPIC_WORK_ID` | The claimed work item | The poller |
| `ANTHROPIC_SESSION_ID` | The session that the work item represents | The poller |
| `ANTHROPIC_WORK_SECRET` | The work item's secret for its session | You |

Only the last one is your responsibility. Your script finds both IDs in its environment when it starts, but the poller does not set `ANTHROPIC_WORK_SECRET`, so you have to forward the secret yourself.